Handing Claude a job with several steps in Cowork involves setting up a workspace, supplying context and running task loops, with plugins available for research, documents and browser tasks. Claude Academy covers these skills in 2.5 hours, across 14 lessons and a single quiz. The name to look for is "Introduction to Claude Cowork".